**Must I add Anthropic's SDK to reach Claude on Amazon Bedrock, or can the AWS library we already use do it?** *Our Python project depends on Boto3 today.*

Boto3 can make the call directly. Create a client for the `bedrock-runtime` service, serialize the request as JSON, and hand it to `invoke_model` along with the model ID:

```python
import boto3
import json

bedrock = boto3.client(service_name="bedrock-runtime")
body = json.dumps(
    {
        "max_tokens": 256,
        "messages": [{"role": "user", "content": "Hello, world"}],
        "anthropic_version": "bedrock-2023-05-31",
    }
)

response = bedrock.invoke_model(
    body=body, modelId="global.anthropic.claude-opus-5-6"
)

print(json.loads(response.get("body").read()).get("content"))
```

You supply `anthropic_version` yourself on this path. The reply has to be read from `body` and parsed before `content` is available. Claude Opus 5.6 is a Covered Model, which carries a data retention requirement that you must meet before calling it.